Async tools, Anthropic's feature for letting Claude keep working while tool calls run, had different coverage by platform at their December 9, 2026 launch. On the Claude Platform, Claude Platform on AWS, and Claude Models on Google Cloud (Anthropic managed), they could be used in both the Messages API and Claude Managed Agents. On Amazon Bedrock, Claude Models on Google Cloud (Google managed), and Microsoft Foundry, they were available only in the Messages API.